The Owner or Primary Owner role is required for the setup that makes Claude hold governed prompts for the allow or deny verdict of an organization's AI security server. Availability is for Enterprise organizations, and the status given in Anthropic's August 5, 2026 announcement is beta. These role and account requirements are those of the inference hooks feature.